Before lunch, Casimir halted a long type-error cleanup. Now he wants it to continue from where it was, and he would rather not describe the whole job again from the beginning.

The cleanup ran as a Claude Code dynamic workflow, a script orchestrating many subagents, and such runs are resumable within the same session. Whether the run is paused, stopped, or failed, he opens it in `/workflows` and presses `p`. Agents that already finished usually return their saved results.

Two snags are possible. The footer of the progress view may not list `p`; in that case he asks Claude to relaunch the workflow with the same script. Timing matters as well: Claude Code refuses to resume a run until that run's agents have exited, so an attempt right after stopping may have to wait for them.